**Two JSON shapes for piped load-test output in the MCP Inspector**

Redirect an MCP Inspector load test into a file or pipe without naming a format, and you receive the summary object by itself, pretty-printed. That unwrapped default exists for compatibility with scripts built on earlier releases. A script that parses the output therefore has to know which shape it will get, because the other JSON shape nests the same summary under a `result` key. You select that wrapped shape, `{ "result": … }`, by adding `--format json`.

```bash
# bare summary
mcp-inspector --cli <server> --method tools/call --tool-name search \
  --tool-arg query=mcp --load > summary.json

# summary under "result"
mcp-inspector --cli <server> --method tools/call --tool-name search \
  --tool-arg query=mcp --load --format json > summary.json
```